**Q: Need one call that shows each member's actual limit and how much they've spent so far this period. Does the Claude organization API have it?**

Yes, the effective spend limits endpoint does this:

```
GET /v1/organizations/spend_limits/effective
```

It lists each organization member's effective spend limit together with their period-to-date spend. The `SpendSummary` object is the per-member row of this effective-limit report. The report is also where to look when a configured `SpendLimit` has an `amount` of `null`: that value only means no numeric cap is set at that scope, and the effective report shows whether a limit applies.